**Q: I was given the Claude Tag Admin permission, so I figured I could set any guest option. Why can't I pick Full access for a channel?**

That value is reserved for organization Owners. For Claude Tag's **How should Claude work in channels with guests** setting, both an Owner and a Claude Tag admin can choose **Restrict** or **Channel only**. Only an Owner of the Claude organization can choose **Full access**, or set a scope back to **Inherit** so that it takes its value from the level above.

The **Claude Tag Admin** permission, which an Owner can grant on the Enterprise plan, delegates many controls but not these two choices. Ask an Owner to make the change on that Slack channel's page.